A consultancy ships a sales-dashboard assistant to clients on different clouds: one on Amazon Bedrock, one on Microsoft Foundry, one on Google Cloud. The assistant fetches several regional figures in one reply, and the lead developer is preparing a one-at-a-time fallback in case some cloud lacks that ability.

Availability gives no reason for the fallback. Parallel tool use, meaning multiple tool calls in a single Claude response, is available through the Messages API for all models on Amazon Bedrock, Amazon Bedrock (bedrock-runtime), Claude Models on Google Cloud (Google managed) and Microsoft Foundry. In the Messages API it is on by default, so nothing needs enabling. The assistant's loop should expect several `tool_use` blocks in one turn and return all the matching `tool_result` blocks together in one user message.